An Access Transparency event with no entry in the beta transparency log arrives from `GET /v1/compliance/activities` with its index key left out entirely. The Activity Feed does not signal this case with `null`. For robustness, write your verifier so that a missing key and a `null` value follow one code path. The key to handle this way is `transparency_log_leaf_index`.